The cash line on the run sheet of the payroll-prep skill, part of Anthropic's Small Business plugin, has two forms. With cash data available, it states the account balance, how much the payroll run takes and on what date, and, as in the skill's example, another queued payment run and what would be left afterward. Without cash data, it says that there is no current balance and states how much the run needs in the account by the pay date.